**What the sign-in prompts leave for you to do in Google Cloud**

Lucía, a graduate researcher, has just created a fresh Google Cloud project. She assumes that launching Claude Code and answering its sign-in questions will switch on everything required.

The login wizard for Google Cloud's Agent Platform, formerly Vertex AI, handles the Claude Code side only. The Google Cloud Platform (GCP) side is her job, and it's done once per project. First she enables the Agent Platform API for the project. Then she opens the Agent Platform Model Garden at `https://console.cloud.google.com/vertex-ai/model-garden` and requests access to the Claude models she wants. Her account also needs suitable IAM permissions. After that, she runs `claude` and lets the wizard configure Claude Code.